**Gamma: a timeline from founding to websites**

Gamma is an AI-powered presentation platform. This timeline follows Anthropic's customer story about the company.

**2020.** Jon Noronha, Grant Lee and James Fox founded Gamma to help invent a new way for people to share ideas. Their first target was the traditional presentation format, which hadn't changed much since PowerPoint introduced the concept of 16x9 slides in the 1980s. The early explorations were fruitful but did not feel compelling enough.

**2022.** Image generators and large language models (LLMs) became widely available and set the team on a new path. Noronha described the company's position as "in between product-market fit": people liked the product, yet it lacked a hook strong enough to pull them away from something familiar. Generative AI supplied that hook.

**March 2023.** The app launched with a video that quickly went viral. Users immediately took to two uses, generating presentations from scratch and iterating on slide content and design.

**After the launch.** Gamma ran an A/B test, a side-by-side trial of two versions, of Claude 3 Haiku against its existing LLM solution. The outcome was positive, and the team quickly shipped the new version of the app to production. Noronha said the 30% improvement in user satisfaction translated into a 20% improvement in the free-to-paid conversion rate.

**At the time of the customer story.** Gamma was taking on websites. It had recently released a Claude-powered feature that lets people use AI to create a website and publish it on a domain they choose, and it had recently raised a Series A led by Accel Partners.